# anthropic-version on Get Chat Project Usage

`anthropic-version` is an optional string header on the Claude API's Get Chat Project Usage endpoint (`GET /v1/organizations/analytics/apps/chat/projects`). Anthropic's example request includes it with the value `2026-10-21`:

```bash
-H 'anthropic-version: 2026-10-21'
```

Because the header is optional here, a request to this endpoint does not have to send it. The endpoint itself serves organizations on a Claude Enterprise plan and needs an API key with the `read:analytics` scope.